**Updating a work item from Claude Platform on AWS**

*We use Claude Platform on AWS. Can I keep my `api.anthropic.com` URL and bearer key for the work item metadata update?*

No. On Claude Platform on AWS, the beta Update Work Item call goes to a regional host and uses AWS credentials with SigV4 request signing:

```bash
curl https://aws-external-anthropic.$AWS_REGION.api.aws/v1/environments/$ENVIRONMENT_ID/work/$WORK_ID \
    -H 'Content-Type: application/json' \
    -H 'anthropic-version: 2026-10-21' \
    -H 'anthropic-beta: managed-agents-2026-04-01' \
    --aws-sigv4 "aws:amz:$AWS_REGION:aws-external-anthropic" \
    --user "$AWS_ACCESS_KEY_ID:$AWS_SECRET_ACCESS_KEY" \
    -H "x-amz-security-token: $AWS_SESSION_TOKEN" \
    -H "anthropic-workspace-id: $ANTHROPIC_AWS_WORKSPACE_ID" \
    -d '{"metadata": {"foo": "string"}}'
```

The `--aws-sigv4` and `--user` options handle the signing, replacing the bearer header. Two more headers go with them: `x-amz-security-token` carries your session token, and `anthropic-workspace-id` carries your workspace ID. The path after the host and the `metadata` body match the direct Claude API call.